The project filter on user activity in the Claude Enterprise Analytics API accepts IDs of classic projects only, and an ID that starts with `chan_` returns a 400 error. With the filter applied, each day's project activity is counted in one place. If the user sent a chat message that day in Chat and Cowork unified (claude.ai chat with Cowork's features), all their project activity is counted in `chat_cowork_unified_metrics.chat`. Otherwise it is counted in `chat_metrics`.